**I'm reading a deployment with Anthropic's Terraform provider and its first user message includes a document. What information comes back about that document?**

Three read-only attributes describe it. In the `anthropic_beta_deployment` data source, the `document` block sits under `initial_events.user_message.content`, the array of content blocks for the user message sent to each session just after creation. Its `context` string holds additional context about the document for the model. Its `source` attribute is the source of the document data, with the nested attributes `base64`, `file`, `text` and `url`. Its `title` string is the title of the document. Of the three, `context` and `title` are plain strings, while `source` is a nested set of attributes.